Room bookings at a community college live in a desktop program with no API, so a developer has Claude click through its screens. The agent runs Claude Opus 5.5 on Amazon Bedrock. After the model changes to Claude Opus 5.6, every request fails with a 400 error.

The agent relies on computer use and declares the `computer_20251124` tool. Claude Opus 5.5 and Claude Sonnet 5.5 accept that tool on Amazon Bedrock, but Claude Opus 5.6 rejects it there and requires the `computer_toolset_20260801` toolset.

Three changes complete the move: declare `computer_toolset_20260801`, drop the earlier version's beta header, and update the agent loop, the code that carries out Claude's actions. With the toolset, the loop handles every `tool_use` block in a turn, since several actions can arrive at once. It reads the action from each block's `name` rather than `input.action`, and echoes `toolset_name` on the matching result.